**Replacing a temporary proprietary model**

A better developer experience was the goal when one AI coding assistant company began searching for a more sophisticated large language model. The proprietary in-house model it had started with was only a stopgap, according to Anthropic's case study, and the search ended at Claude. That company, whose stated priorities are privacy, security and personalization, is Tabnine.